The adversarial re-derivation pass in the claude-tag-oncall plugin is a check of an oncall chart against its raw rows, run before anything uploads. The plugin's charts reference also says where to report it. Claude states that the pass ran in the message, where the skill's format has room for it, and never on the chart itself.